Lena, a solutions engineer, spent a weekend polishing her workshop agent until its answers were as good as she could make them. Her co-host suggests the opposite: hand out a version that crashes, so people have something to fix.

Neither suits a breakout in Anthropic's agent-sdk-workshop repository, where a breakout is an agent for one use case that attendees run and refine. Its starting config, in `config.py`, should work out of the box: it runs and produces plausible output. It should also be intentionally imperfect, so attendees can make it better through steps such as adding a sub-agent or adjusting the prompt. Lena can pull back from her polished version, for instance by leaving one entry out of `SUBAGENTS` or simplifying `SYSTEM_PROMPT`, while making sure the agent still runs and gives believable results.